**Why the MCP Inspector accepts a specific address but rejects `0.0.0.0`**

DNS-rebinding attacks target services that listen on every interface at once. The MCP Inspector accordingly treats two kinds of bind differently. A specific address, such as `HOST=192.168.1.50`, counts as one deliberate exposure and is allowed with no opt-in. A wildcard address, whether written `0.0.0.0`, `::` or any equivalent way, is refused until you set the environment variable `DANGEROUSLY_BIND_ALL_INTERFACES=true`.